**Post-incident review: a data-migration agent that stopped early and moved too fast**

*Background.* An agent on `claude-opus-5-6` used async tools on the Claude Messages API through a hand-written Python loop. Its custom `verify_backup` tool took several minutes, so the loop answered each call immediately with a running result (a `tool_result` with `status: "running"`) and sent the final result later. A second custom tool, `drop_old_tables`, was destructive.

*Finding 1: the loop quit with work outstanding.* The loop's condition was `while stop_reason == "tool_use"`. In one run, the model told the user that verification had started and ended its turn, so the loop exited and the outcome was never delivered. Ending a turn while a call is running is normal and doesn't end the work. A loop that stops on `end_turn` has the same flaw. The loop now checks for running calls, waits for the result and sends it in a new `user` message.

*Finding 2: a brief overload cancelled a job.* The client used the SDK's default of 2 retries. During a short API overload, the retries ran out within seconds, the loop ended, and its `finally` block stopped the verification that was still in progress. The client now sets `max_retries=10`.

*Finding 3: nothing guarded the destructive step.* With async tools, `claude-opus-5-6` keeps working while a call runs, so it can call a risky tool before an approval or a check has passed. The application had relied on the model's reading of tool results to hold `drop_old_tables` back. The handler for that tool now refuses to act until the application's own records show a passed verification. Deploys and payments need the same kind of enforcement in code.